A rate of $5 for every million tokens of input and $25 for every million tokens of output applies to two Anthropic models: Claude Opus 4.8 and Claude Opus 5. Each output token therefore costs five times as much as each input token. At those rates, one million tokens sent to Claude Opus 5 plus one million tokens generated by it come to $30.